**I'm new to multiagent sessions in Claude Managed Agents. I listed my subagents on the coordinator. Is there anything I should put in its prompt, or does it just figure things out?**

The coordinator, the agent that hands out work in a Managed Agents (beta) multiagent session, receives delegation tools automatically, but its `system` prompt should say how to use them. Cover four points: which work to hand off and to which agent, how many subagents to run at once, what the coordinator keeps for itself, and what is too small to delegate. For example:

```python
system = (
    "Send the changed paths and invariants to three Concurrency reviewers in parallel, "
    "and the module path and test command to Test writer. "
    "Keep design decisions and the final summary for yourself. "
    "Do one-line fixes yourself rather than delegating them."
)
```

Pass this Python string as `system` in `client.beta.agents.create()`.